# Questions and answers: timing and PR Steward on bot pull requests

These answers cover PR Steward in Claude Code on github.com, for a pull request from another service's bot that the `steward:` block in `.claude/skills/steward/SKILL.md` already lists.

**I added our first `steward:` block twenty minutes ago. Why is nothing happening?**
A block that was added less than an hour ago to a repository that had none may not be in effect yet. Give it up to an hour, and then comment `@claude steward`.

**We listed the bot today. Will PR Steward start on last week's open pull requests?**
Not by itself, if nothing has happened on them since. A pull request that was open before you listed the bot, or before the repository was set to **On**, is passed over while it hasn't been pushed to, reopened, or marked ready for review. You can comment `@claude steward`, or get the bot to push again, which runs the checks again.

**A check failed three days after the bot's last push. Does that trigger PR Steward?**
No, unless the pull request was reopened or marked ready for review within the 24 hours before that failure. The automatic start needs a check that failed in the 24 hours following the most recent open, reopen, ready-for-review change, or push. Outside that window, start it by commenting `@claude steward`.

**The timing looks fine. What else on the pull request should I look at?**
See whether auto-merge is on. It is among the causes to check when PR Steward didn't start by itself on a bot's pull request.